**A quick size check for a growing transcript**

Ben is prototyping a text adventure game narrated by Claude through the Claude API. Sessions run long, and he wants a rough sense of how big the story has become without adding much code.

The Claude Cookbook recipe "Session memory compaction" (January 2026), which condenses long conversations into a summary before context limits cause information loss, includes a tiny Python helper for estimating tokens, the units in which context is measured:

```python
def estimate_tokens(text: str) -> int:
    """Rudimentary token estimation: 1 token per 4 characters."""
    return len(text) // 4
```

It divides the character count by four and drops the remainder, so a 2,000-character scene comes out as 500. The docstring itself calls the method rudimentary: it assumes 1 token per 4 characters. Ben should read the result as an approximation and not as an exact count.